After a florist agreed to have her reports match the deep green of her website, the person building the page wondered how many style rules would need editing to recolor it.

Under the house style of Anthropic's small-business plugin (`shared/artifact-style.md`), the change happens in one place. Every component reads its colors from tokens, named CSS values like `--good` or `--paper-raised`, and never from a literal hex value written in a component rule. The status tags show the pattern:

```css
.status--good { background: var(--good-soft); color: var(--good); }
.status--warn { background: var(--warn-soft); color: var(--warn); }
.status--critical { background: var(--critical-soft); color: var(--critical); }
```

Because each rule points at a token, a single override point recolors the whole page correctly. That point can be the business's brand colors, as with the florist, or the dark-mode block that serves the other theme.